At a regional retailer, a platform engineer maintains an inventory service that is slow to respond under load. Merchandisers working with Claude in Excel report that the link to it sometimes fails with "timed out".

The retailer runs the Claude for M365 add-ins through Microsoft Foundry, and the inventory service is a connector, an MCP server configured by the admin. In the add-in, "timed out" means the browser gave the add-in no response, and one possible reason is that the MCP server took more than 15 seconds to answer. The engineer measures the server's response time against that 15-second mark.

Slowness isn't the only explanation. The same error can come from a server or authorization server host missing from the network allowlist, missing CORS headers, or an `http` address, so she checks each of those as well.